Before launch, the architect of an online bookstore's recommendation chat fills in a dependency register. For the mechanism that sends refused requests to another model, she must record its maturity, where it runs and how it is switched on.

The mechanism is server-side fallback, which performs the retry inside the same API call. Two platforms support it: the Claude API and Claude Models on Google Cloud (Anthropic managed). Its status is beta on both, so neither row can be marked otherwise.

The beta header is `server-side-fallback-2026-07-01`. Python SDK code supplies it as `betas=["server-side-fallback-2026-07-01"]` on `client.beta.messages.create`, together with `fallbacks="default"` and a supported model such as `claude-sonnet-5-6`.